**Returning a fetched image from a TypeScript tool**

*I've got `fetch` pulling down an image in my Claude Agent SDK `tool()` handler, but I'm unsure how to turn the response into something Claude can view. What's the conversion?*

Read the body into a `Buffer`, grab the content type with `image/png` as a default, and return the buffer as base64 in an image block.

```typescript
import { tool } from "@anthropic-ai/claude-agent-sdk";
import { z } from "zod";

tool(
  "fetch_image",
  "Fetch an image from a URL and return it to Claude",
  { url: z.string().url() },
  async (args) => {
    const response = await fetch(args.url);
    const buffer = Buffer.from(await response.arrayBuffer());
    const mimeType = response.headers.get("content-type") ?? "image/png";

    return {
      content: [{ type: "image", data: buffer.toString("base64"), mimeType }]
    };
  }
);
```

Leave `data` as raw base64 with no `data:image/...;base64,` prefix. Claude views PNG, JPEG, GIF, and WebP images directly; any other type is saved to disk and Claude gets the path as text.